Claude Code's permission system layers four protections: prompt-injection detection, static analysis, sandboxing and human oversight. A small set of safe commands is pre-approved out of the box. Everything that you add with `/permissions`, the command for pre-allowing common safe commands, is additive to that baseline. Sandboxing is off by default and may be disabled by your organization's policy.